**We handle privileged material. My understanding is that Anthropic never trains on anything, on any plan, and that every admin controls retention. Is that what Claude for legal teams promises?**

The commitment is narrower than that. Anthropic's Claude for legal teams page says that on Team and Enterprise plans, Anthropic doesn't train on your content by default. The retention control is attached to one plan: Enterprise admins set how long content is retained. Anthropic adds that a lawyer stays in charge of the work and judgment, and it points readers to its separate guidance on privilege and confidentiality. So the training statement covers two named plans and describes a default, while the retention statement covers Enterprise.